**Q: `/demand-draft` asked me about tone, deadline, marking and signer before writing anything. What do my answers actually change in the letter?**

They shape five parts of it. In the `demand-draft` skill, from the litigation-legal plugin in Anthropic's claude-for-legal repository, those four questions make up the posture for the matter. The answers drive:

- the verb choice that sets the tone
- the consequence language
- whether the letter carries a `Without prejudice` header or omits it
- the signature block
- the compliance deadline

The skill treats these answers as matter-level, so it takes them from the intake's `## Posture` section or from the user and does not use a practice-level default.